# Design note: choosing a Google Cloud region for a customer-owned storage bucket

**Context.** With Enterprise Frontier Safeguards (in beta), customer-owned storage places a workspace's Sealed Safety Data in a bucket that you own. For Google Cloud Storage, you name the region when you register the bucket as an External Storage, Anthropic's record of it in the Admin API.

**Allowed values.** Any entry in the **Google Cloud region** list of the Claude Console's **Connect storage** dialog works. It must be a single region, not a dual-region or multi-region.

**Recommended value.** Anthropic recommends `us-east5`, since that is the region from which Anthropic reads and writes the bucket. Placing the bucket elsewhere can affect what you pay for network transfer.

**What the choice controls.** The region decides one thing: where your cloud provider stores the bucket's objects. Model inference runs in the same place whichever region you pick, and the location where Anthropic processes your data is also unaffected.

**When a value is refused.** The activate request asks Anthropic to check your setup. If Anthropic rejects the region, the project number, or the bucket name, that request returns a 400 error that carries no `error.details.error_code`. The instructions are in the error's `message`.

**Changing the value.** To change a `provider_config` field such as `region` before any workspace uses the bucket, delete the External Storage and register again. In the Python SDK:

```python
import anthropic

client = anthropic.Anthropic()

deleted = client.beta.organization.external_storage.delete(
    "estrg_01SDCCSbTxrXDpWc1phhtcfK"
)

print(f"id: {deleted.id}")
```

This call works only for a record that no workspace has ever used, which means its status is `pending_configuration` or `available`. Anthropic removes the record immediately. The bucket and the grants to Anthropic remain in your Google Cloud project.